Being able to hand an agent a problem the way one would hand it to a coworker, such as an exception that has started appearing or a customer's complaint, is the target that guides Ramp's decisions about which systems and what level of access a model gets. CTO Rahul Sengottuvelu explained this during Office Hours with Boris Cherny. By his account, a shortcoming in the harness or the model leads Ramp to try adding tools, context and agency for the model.